**To be safe I resend the last summarized message after the compaction block, for overlap. Harmless, right?**

It isn't harmless if you return thinking blocks to a Claude model with preserved thinking, which checks earlier thinking against the conversation that produced it. Summarized messages must not be sent again. The kept turns, meaning the ones after the compaction block, have to pick up directly where the summarized messages ended. Suppose messages 1 to 9 were summarized: send the block, then message 10 onward, each exactly as it is in your history. Repeating message 9, skipping message 10, inserting a message in between or editing a kept message all break the condition, and the kept thinking fails. These rules belong to compaction in the Claude API, in beta with header `compact-2026-09-04`.